**Structured output helpers in the Anthropic TypeScript SDK**

The structured output helpers in the Anthropic TypeScript SDK parse structured JSON outputs from Claude. They accept a schema in any of three forms: JSON Schema, Zod, or any library that implements Standard Schema, such as Valibot or ArkType. Each form has a function that builds the value of `output_config.format`. Standard Schema support is currently available under the beta namespace and is used with `client.beta.messages.parse()`, while the Zod and JSON Schema helpers are used with `client.messages.parse()`.

```ts
import { jsonSchemaOutputFormat } from '@anthropic-ai/sdk/helpers/json-schema';
import { zodOutputFormat } from '@anthropic-ai/sdk/helpers/zod';
import { betaStandardSchemaOutputFormat } from '@anthropic-ai/sdk/helpers/beta/standard-schema';
```